**Q: A colleague mentioned that PitchBook's Claude listing has tools for startup exits and for valuations. Did she have that right, and what are they called?**

She was right on both counts. PitchBook Premium in the Claude marketplace lists a VC exit predictor tool, where VC means venture capital, and a valuation estimates tool. Their exact names are:

```
pitchbook_get_vc_exit_predictor
pitchbook_get_valuation_estimates
```

These are two of the 23 tools that the listing names, all of which carry the `pitchbook_` prefix. The listing provides the names only and doesn't explain how the predictions or estimates are produced. PitchBook Premium is for PitchBook clients and brings PitchBook's private capital market intelligence into Claude.